**Q: MVB Bank has all these reusable automations, but how does a team there figure out which one suits its own process?**

MVB Bank built a second "digital worker," its name for an automation, for that purpose. Anthropic's case study on the bank explains that reuse depends on knowing where an existing worker fits. This second worker does three things for a team. It guides the team through mapping its process, it spots where that process can improve, and it recommends solutions. The recommendations are drawn from the technology and digital workers MVB already has, such as its reusable document-reading worker built on Claude.